**Q: What does "AI fluency" actually mean in Anthropic's courses? Is it just being good at prompts?**

It is broader than that. The AI Fluency Framework, taught in the Claude Academy course "AI Fluency for creative work", defines it as the ability to interact with AI systems in ways that are effective, efficient, ethical, and safe. The framework divides that ability into four interconnected competencies: Delegation, Description, Discernment, and Diligence. Together they form what the course calls the Two Nested Loops, with Description and Discernment as the inner loop and Delegation and Diligence as the outer loop.